`IncreaseRequestApproveResponse` is an object in the Claude API's spend limit Increase Requests resource. It has eleven fields, and `type` defaults to `"spend_limit_increase_request"`. The fields and their declared types are:

```
type: "spend_limit_increase_request"
id: string
actor: SpendLimitIncreaseRequestActor
created_at: string
period: SpendLimitPeriod
resolution: SpendLimitIncreaseRequestResolution or null
resolved_at: string or null
resolved_by: SpendLimitIncreaseRequestResolvedBy or null
spend_limit: SpendLimit or null
spend_summary: SpendSummary or null
status: SpendLimitIncreaseRequestStatus
```